A logistics startup that plans delivery routes runs everything in Amazon's cloud. Its engineers already sign in there daily and want their Claude terminal commands to use those same credentials.

The Anthropic CLI (`ant`) supports Claude Platform on AWS from version 1.42.0, and `ant apply` needs a newer version than that. Two settings are required, a region and a workspace ID, given as variables or as flags:

```sh
export AWS_REGION="<region>"
export ANTHROPIC_AWS_WORKSPACE_ID="<workspace-id>"
ant models list
```

The flag equivalents are `--aws-region` and `--aws-workspace-id`. With these in place, commands go to the AWS gateway, `ant apply` included, although `ant beta:worker` doesn't read these settings. Requests are signed with SigV4 using whatever the AWS default credential chain finds: `AWS_PROFILE`, SSO, environment keys or a role.